**Q: I keep hearing that bulk deletion in Claude happens in "Recents", but I can't find it. Where is it? I'm on Max.**

Move your pointer so it hovers over the left side of the window, then select "View all". That takes you to your Recents, the list of conversations where you can delete several at once. This route applies to Claude's consumer products, such as Claude Free, Pro and Max. After you arrive, hovering over a conversation reveals a selection box. Check the box for each conversation you want to remove, and click the "Delete Selected" button.